Changing only the model, only the platform or only the API can alter whether Claude runs at fast speed. On the Claude API's Messages API, swapping Claude Opus 5.5 for Claude Opus 5 moves from available to research preview and adds the `fast-mode-2026-02-01` beta header. Swapping to Claude Opus 5.6 there gives a pairing that is not listed at all. Because just select models have it, fast mode (faster inference, same model) needs a status and header check for all three choices together.